**Q: Streaming chat app on the Claude API, multi-turn. What do I need to know about thinking blocks beyond the fact that they exist?**

Four things. A thinking block is the part of a Claude API response that holds thinking, and these blocks come with summaries and with signatures. They can be streamed, which matters for your streaming handler. They can also be sent back to the Claude API, which matters for your multi-turn history, and sending them back follows documented rules. Look up those rules before deciding how to store and replay the blocks. The thinking blocks reference in the Claude Platform docs treats each of the four topics: summaries, signatures, streaming, and sending blocks back.